**Reading `stop_reason == "pause_turn"` in a Skills response**

A stop reason of `pause_turn` tells a Claude Messages API client that the API paused an Agent Skill operation that was running long. Skills, which execute through the code execution tool, can need more than one request to complete their work. The client lets Claude carry on with the same turn by making another request that includes the paused response unchanged, along with the container ID from that response.